Three volunteers speeding up a board-game rules lookup on the Claude API keep misreading each other's notes. One writes "test" for a choice of model, another for a bundle of tweaks, and the third for an evening's batch of timings.

The measured latency search for the Claude API gives each idea its own word. A **configuration** is one combination of model x effort x thinking. A **combination** is a set of changes switched on together and tried on the best configurations. A **pass**, also called a "run", takes a set of configurations over the same tasks, interleaved, with the current setup always among them as the baseline. A **full pass** covers the whole eval, less any tasks set aside. In these terms, the first volunteer's note concerns a configuration, the second describes a combination, and the third reports a pass.